Codes from 1001 to 1005 in the Zoom Video SDK for Windows point to authentication. Code 1001 is `ZoomVideoSDKErrors_Auth_Error`, 1002 is `ZoomVideoSDKErrors_Auth_Empty_Key_or_Secret` and 1003 is `ZoomVideoSDKErrors_Auth_Wrong_Key_or_Secret`. The last two are 1004, `ZoomVideoSDKErrors_Auth_DoesNot_Support_SDK`, and 1005, `ZoomVideoSDKErrors_Auth_Disable_SDK`. In the partner-built Zoom plugin's Windows reference, kept in anthropics/knowledge-work-plugins, these values sit under the comment "Auth errors (1000+)" inside the `ZoomVideoSDKErrors` enum.